**Getting feedback to Claude after a tool finishes**

Exiting with code 2 sends a hook's stderr back to Claude, whereas exiting with code 0 displays its stdout in the transcript, and any `systemMessage` becomes part of the context. The hook-development skill in plugin-dev gives these rules for the Claude Code event meant for logging, giving feedback and reacting to results once a tool has finished. That event is named PostToolUse.